On a product's login page, a Claude sign-in button begins a Sign in with Claude (beta) login. Each click sets off three jobs for the developer's app. It sends the user to Claude, it exchanges the code that comes back for an ID token, and it finds the user's existing account or creates a new one.